**I'm reading through the cash-flow-snapshot skill. When do its gotchas and worked-example files get loaded?**

Each has its own trigger. The cash-flow-snapshot skill in Anthropic's Small Business plugin (GitHub repository anthropics/knowledge-work-plugins) lists the two in a reference table:

| File | Load when |
|---|---|
| `reference/gotchas.md` | When a connector returns unexpected data or variance is extreme |
| `reference/examples/worked-example.md` | When modeling the output format for a new data shape |

So the skill points Claude to `reference/gotchas.md` when something about the incoming data looks off, whether a connector's results are unexpected or the variance is extreme. It points to the worked example when Claude needs a pattern for formatting output from a new data shape.